**What omitting `effort` does on a model change**

The `effort` setting in a Claude Managed Agents (beta) agent's `model` field controls the model's effort level. Leave it out of an update to a new model, and a default level for that model applies, provided the model takes an effort level at all. That default might differ from the same model's Messages API default. Choose the level again for the new model, starting from its recommended level.